A platform engineer at a publishing company has heard colleagues talk about building a server and a client to connect Claude to their systems. He wants a guided walk through both sides before he writes anything.

Claude Academy's course "Claude with Google Cloud's Vertex AI" teaches this in its "Model Context Protocol" section, which abbreviates the name as MCP. The lessons run in this order: Introducing MCP, MCP clients, Project setup, Defining tools with MCP, The server inspector, Implementing a client, Defining resources, Accessing resources, Defining prompts, Prompts in the client and MCP review. He can follow them from setup through tools, resources and prompts, then take the quiz on Model Context Protocol that ends the section.